**The `tunnel_domain` key and hostname lookup**

The `tunnel_domain` key holds the tunnel's domain, such as `abcd1234.tunnel.anthropic.com`, in the proxy config file `config/mcp-proxy.yaml` for MCP tunnels on Claude Platform (research preview). It is required in both Docker Compose flows, with and without programmatic access. The proxy removes this suffix from each incoming hostname, and the subdomain that remains is looked up in `routes`, the map of subdomains to upstream URLs.

```yaml
tunnel_domain: ${TUNNEL_DOMAIN}
routes:
  echo: http://hello-mcp:9000
```

`${TUNNEL_DOMAIN}` is filled in by the shell when the file is written.